**Q: We've been going through the pause reasons in the Anthropic Terraform provider, and I count five "archived" error types for deployments: agent, environment, memory store, vault and workspace. Did I miss any?**

Your count matches the schema. In the `anthropic_beta_deployments` data source, the failed run's error for a paused deployment appears under `items.paused_reason.error.error`, and five of its 14 read-only attributes end in `_archived_error`. Their exact names are `agent_archived_error`, `environment_archived_error`, `memory_store_archived_error`, `vault_archived_error` and `workspace_archived_error`. Files, skills and session resources have no `_archived_error` attribute in that list, and appear there only with the `_not_found_error` ending.